A logistics company has twelve developers and forty people in sales and operations. Tomás, who administers its Claude Team plan, wonders whether everyone must get the same kind of access when only the developers write code.

They don't have to. On the Claude Team and Enterprise plans, admins choose between standard and premium seats and assign them according to individual user requirements and organizational roles. A premium seat gives its user both Claude and Claude Code, Anthropic's coding agent, so that person can work with Claude throughout the entire development lifecycle. Tomás can give premium seats to the twelve developers and standard seats to the sales and operations staff, because the choice follows each person's needs and role.